**Two anthropic.com links about Claude Sonnet 5.6 landed in our team chat, and both have "opus" in the URL. Are they the right ones, and which is which?**

If they match the two below, both apply to Claude Sonnet 5.6 despite the Opus 5.6 name in the address. The system card, at https://www.anthropic.com/document/claude-opus-5-6-sonnet-5-6-system-card, contains the safety evaluations and deployment decisions for Claude Sonnet 5.6. The announcement, at https://www.anthropic.com/claude-opus-5-6-and-sonnet-5-6, is the launch post for the model, which was released on December 21, 2026. Open the system card when someone asks how the model was evaluated for safety, and open the announcement when you want to read the launch post.